An aquarium's education officer wants a Ruby script that puts a visitor's question to Claude and shows the answer on a kiosk screen. The first test question is about geography, to check that the plumbing works.

In the Anthropic Ruby SDK, `client.messages.create` sends the request. This one names the model (Claude Opus 5.6, written as a Symbol), sets `max_tokens`, and passes one user message:

```ruby
require "anthropic"

client = Anthropic::Client.new

message = client.messages.create(
  model: :"claude-opus-5-6",
  max_tokens: 16000,
  messages: [{ role: "user", content: "What is the capital of France?" }]
)

message.content.each { |block| puts block.text if block.type == :text }
```

The reply is not a single string. `message.content` is an array of blocks of different kinds, so the last line walks through them and prints only those whose type is the Symbol `:text`. Without that check, `.text` raises NoMethodError on any block that isn't a TextBlock.